Weeks ago, a technical writer installed a Claude Code plugin for her own use; no repository setting switches it on. After she tidied up some folders, the plugin's files were gone, and the **Errors** tab of `/plugin` began showing `Plugin "<name>" not cached at <path>`.

When a repository's `.claude/settings.json` isn't what enables the plugin, the fix is a plain install from the shell:

```shell
claude plugin install <name>@<marketplace>
```

This command downloads the plugin again when Claude Code still has a record of it but its install directory is missing. `<marketplace>` stands for the catalog she installed it from. She then types `/reload-plugins` in her Claude Code session, after which the **Errors** entry disappears and the plugin is listed under **Installed**. A plugin that a repository's settings enable is installed from the project with `--scope project` instead.